# Worked example: planning a company rollout of Claude Desktop

An IT administrator named Priya is asked to bring Claude Desktop, Anthropic's desktop app for Claude, to a company where the designers use Macs and the finance staff use Windows PCs. The engineering group also wants MCP servers available. MCP (Model Context Protocol) is an open standard. Priya sorts the request into four parts.

1. **Two operating systems.** Both groups can be served, because Claude Desktop is deployable on macOS as well as Windows. Priya notes that the Claude Help Center keeps the deployment instructions in two guides, one per platform, so she assigns the macOS guide to the design machines and the Windows guide to the finance machines.

2. **Company-level setup.** Her manager asks whether the app can be configured for an enterprise. It can: enterprise configuration is supported in Claude Desktop, and the Help Center article "Enterprise configuration" is where she goes for it.

3. **Servers for engineering.** For the MCP request, Priya chooses desktop extensions, which Claude Desktop supports and which can be used to deploy enterprise-grade MCP servers.

4. **Permitted extensions.** Since extensions are now part of the plan, she adds the desktop extension allowlist, a list of allowed extensions that Claude Desktop offers and that can be enabled.

Her finished plan has two deployment tracks, one for each operating system, along with enterprise configuration, desktop extensions for the MCP servers, and a task to enable the allowlist.